**Q: I'm new to this. How does an organization like NBIM encourage staff to experiment with Claude when so much of its financial data is sensitive?**

Norwegian Bank Investment Management (NBIM), which manages Norway's sovereign wealth fund, paired encouragement with rules. Its approach to the Claude rollout was "learning by doing": employees were encouraged to create projects and to share best practices. At the same time, NBIM established clear principles around data confidentiality levels and security assessments, ensuring that AI tools could be used safely with sensitive financial data. Both halves of this approach are described in Anthropic's financial services guide to building autonomous AI agents, in its account of how NBIM implemented Claude across the organization.